# Six mistaken beliefs about Compliance API chat content

Each statement below about the Compliance API endpoints for claude.ai chats, files, projects and project attachments is wrong. The correction follows it.

**"Any Claude organization can call them."** Access is limited to Claude Enterprise organizations, which use the endpoints for eDiscovery (electronic discovery) exports, data loss prevention (DLP) enforcement and responses to account deletion.

**"They are also where Cowork and Claude Code transcripts come from."** Transcripts of sessions in apps like those are covered by session transcript retrieval, which is separate.

**"An Admin API key has enough privilege."** A call made with an `sk-ant-admin01-...` key returns 403 Forbidden. The endpoints need a Compliance Access Key (`sk-ant-api01-...`) created in claude.ai, the only key type that can hold `read:compliance_user_data` for retrieval and `delete:compliance_user_data`, which the delete endpoints require on top of it.

**"A chat that continues in a cloud session is split into two records."** Chats in the unified Claude experience are returned like any other chat, and one that carries on in a session in the cloud arrives as a single chat. Claude's work there shows up in message `content` as `tool_use` and `tool_result` blocks, with some documented exceptions that chat messages do not return.

**"Everything can be recovered later."** The organization's retention policy sets how long chat, file and project content is kept. After a hard delete, whether it came from the Compliance API or from an expired retention window, the chat is not retrievable.

**"Every list option works organization-wide."** When `user_ids[]` is omitted from the chat list, backward paging with `before_id` is unsupported and the `project_ids[]` filter is unavailable. Both belong to the user-filtered form of the query.